First he tried `https://localhost/verdict`, then the office name `https://vetting.example.com/verdict`, which maps to a machine on the internal network. A developer at a print-on-demand shop got a different error from claude.ai for each attempt and wonders why.

**Test connection** in Inference hooks, which checks the AI security server that gives a Claude Enterprise organization its allow or deny verdicts, separates the two cases. "Private or internal IP" appears when the host written in the URL is itself a private or internal IP address, an IPv6 address, or `localhost`. That explains the first attempt. A hostname that resolves to a private address produces "Transport error", which explains the second.

"Transport error" also covers failed DNS resolution, a failed TLS handshake, and a failed connection, so those are worth checking as well. The endpoint needs a publicly routable host.